A self-hosted Claude Managed Agents server that accepts tokens from several OpenID Connect issuers still ties terminal login to just one of them. The operator picks that issuer's entry in `auth.issuers` and gives it the client ID of the login application in `login_client_id`; no second entry may do the same. Unless told otherwise, the login asks for `[openid]`. A different set of scopes is possible only with that client ID in place, and it is written in `login_scopes`.